The `budget` object, which caps the list cost of a Claude Managed Agents (beta) session, can be attached only at creation. After a session has been created with one, the budget can be changed or removed. A session that was created with no `budget` cannot have one added afterward, so the create request is the single opportunity to give a session a spending cap.